A logistics company already records its staff's Claude chat conversations. Now its developers are starting with Claude Code and its planners with Cowork, and Iñaki, the security engineer, has blocked out two weeks to build separate collectors for each.

He can cancel that work. The Compliance API, Claude's record of activity feed events, chat data, and file content, extends to both products, generally available for Enterprise customers. Cowork is covered through Claude, Claude Desktop, and Claude Mobile. Claude Code is covered through the CLI and Claude Desktop. Both run on the organization's existing Compliance Access Key and settings, so there is nothing extra to integrate. The key and configuration that Iñaki's company uses for Claude chat carry over to the developers' and planners' sessions on those surfaces.